**What actually has to go in a nonprofit's AI policy for Claude? I don't want to write twenty pages.**

You don't need twenty. Claude Academy's tutorial on data handling and AI use policy for nonprofits aims for one page, built from six decisions that you, as the admin, work through with whoever signs the policy. Each decision turns into a short section:

1. Purpose: why the organization uses AI.
2. What is encouraged, what needs a conversation first, and what is off-limits.
3. How Claude handles the organization's data.
4. A person checks the output.
5. Which tools staff use.
6. The policy owner, the Claude account's Primary Owner, the signer and the review date.

The tutorial covers both Team and Enterprise plans.